Looking for a bundled skill in Claude Code requires a different command than looking for one that comes from your project, your user scope or a plugin. Bundled skills show up in the skills section that `/context` prints as part of its context window breakdown. The dedicated listing of project, user and plugin skills, which leaves the bundled ones out, comes from `/skills`.